To tell Claude that a tool call failed, an application using the Messages API answers the call with the same kind of block it uses for a success, a `tool_result`. The error message goes in the block's `content`, and it should cover two things: what went wrong and what Claude should try next. One extra field distinguishes the block from a successful result, `is_error` set to `true`.